One morning, a cloud call that Claude's sessions had made for weeks starts failing, and site reliability engineer Noor confirms that nobody upgraded the proxy. Her team runs Claude Code's self-hosted Agent Proxy with `SELF_HOSTED_AGENT_PROXY_BLOCK_DANGEROUS_CLOUD_CALLS`, the variable for best-effort blocks on risky cloud calls, set to `all`.

Anthropic's check of each request is what applies these blocks, so behavior can change while the proxy's version stays the same. Calls can start failing if Anthropic adds calls to a type that is blocked, or adds a new type while `all` is in use.

To keep a fixed set of types, Noor can list them by name, for example `secrets,credentials,compute,storage`. That fixes which types apply, but calls that Anthropic adds to a listed type can still begin to fail.